**Can a pinned plugin change versions without anyone choosing?**

It can, in one case. An administrator saves a version of an organization-owned Claude Enterprise plugin in claude.ai, the pin was last set in claude.ai, and the newest version before that save was either the served one or one waiting on a content scan. The save might then go live unprompted. If the newest earlier version was another one (for example, your Plugins API upload that is not served yet), or if the pin was last set through the Plugins API, the save is only stored until chosen. The flag `served_version_pinned` stays `true` even when the served version changes this way.